Plain-language explanations of a tool and its inputs can sit directly in Java code when the Anthropic Java SDK derives a Claude tool from a class. Text about a single parameter is attached to its public field with `@JsonPropertyDescription`, whether that field is a `String` or an enum. Text about the whole tool is attached to the class with `@JsonClassDescription`. Both are imported from `com.fasterxml.jackson.annotation`. Jackson cannot instantiate non-static inner classes, so a nested tool class has to be `static`.

```java
enum Unit { CELSIUS, FAHRENHEIT }

@JsonClassDescription("Get the weather in a given location")
static class GetWeather {
    @JsonPropertyDescription("The city and state, e.g. San Francisco, CA")
    public String location;
    @JsonPropertyDescription("The unit of temperature")
    public Unit unit;
}
```